**Q: I administer the org that's applying for EFS, but not two others we linked in the portal earlier. I also sign in with a personal email. Problem?**

Both points need fixing. To apply for Enterprise Frontier Safeguards (EFS, in beta), you need the Organization Admin role in every organization already linked in the Verification Portal, Anthropic's site for applying to programs. This holds on Claude Platform, Claude Platform on AWS and Claude Models on Google Cloud (Anthropic managed), so get that role in the two linked organizations.

The email matters on Claude Platform, where you must sign in with a work email address on your company's domain. An individual account can't apply on Claude Platform either.